To capture how each of them writes, Anthropic's business development reps run a voice skill in Claude over their own documents, messages, and emails, which produces a writing-style profile. That profile is combined with a thin system prompt and with the team's sales knowledge base, from which product facts are drawn. According to John Albert's August 7, 2026 article, these three components together make up the team's inbox skill, the workflow that drafts replies for reps to review.